Either of two stop reasons can accompany a failed summary on a Claude API message thread. Ordinarily it is `"compaction"`; when safeguards blocked the summary it is `"refusal"`. In both cases threshold compaction (beta header `compact-2026-01-12`) has halted the request at the token trigger and left the summary empty. A test on `stop_reason` alone would miss the second case. What both responses share is a `compaction` block whose `content` is `null`, so look for that block.